**Design note: a two-stage job in one Managed Agents session**

Goal: build a financial model, then write a summary memo based on it, using Claude Managed Agents (beta). Each stage is an outcome, a deliverable described in a `user.define_outcome` event and graded against a rubric.

**Sequencing.** A session works on a single outcome at any moment, so the two stages run in series. The orchestrator holds back the memo's `user.define_outcome` until the model stage emits a terminal `span.outcome_evaluation_end`. Four results count as terminal: `satisfied`, `max_iterations_reached`, `failed` and `interrupted`. A `needs_revision` result is not on that list, and the orchestrator keeps waiting when it sees one.

**Why one session.** History carries over between chained outcomes, so the agent writing the memo retains the record of the modeling work. A terminal result does not use the session up. It can take a new outcome, or the user can follow up with conversational questions about the finished work.

**How stages are declared.** Neither stage can be configured as a field on `sessions.create()`, which has no place for `outcome`, `rubric` or `description`. Both are sent as events.

**Guard before chaining.** The orchestrator checks why the session is idle. If it is waiting on the client (`stop_reason: requires_action`) or paused at its budget (`budget_reached`), only settle events are accepted, and a chained `user.define_outcome` is rejected with a 400.

**Collecting results.** The agent writes both deliverables to `/mnt/session/outputs/`. This plan assumes a sandbox that is not self-hosted, because self-hosted sandboxes lack that directory.